**How many people touched a plugin**

An admin who asks how many different people installed or used a plugin needs a count in which each person appears once. Over a date range (a request with `starting_date`), a member who was active on three days should add one to the total and not three. The Claude API handles this by computing an exact distinct count across the window instead of summing days. Install-only users are part of the figure, next to those with invocations. In rows from Get Plugin Usage (`/v1/organizations/analytics/plugins`), this value is `distinct_user_count`, which covers a single day when a day is requested.